**PROCEED and PIA REQUIRED in use-case-triage**

PROCEED and PIA REQUIRED are two of the four classifications issued by the `use-case-triage` skill in the `privacy-legal` plugin of Anthropic's anthropics/claude-for-legal repository. PROCEED means that no privacy impact assessment (PIA) is needed and that standard safeguards apply. PIA REQUIRED means that an assessment is needed, either before deployment or alongside it. The other two classifications are DPIA MANDATORY and STOP.